**`session.thread_status_terminated` and replayed calls**

`session.thread_status_terminated` is the Claude Managed Agents event that a client tracks to know which threads have terminated. It matters for sessions with async tools, a setting that covers subagents and delivers their waiting calls to the session stream. A client that replays history after reconnecting can come across a call from a subagent thread that has already terminated, and start it. Tracking this event lets the client drop such a call.